**We want Claude Code spans going to a different endpoint than our metrics. If I set trace-specific headers, do they wipe out the shared ones?**

They don't. Claude Code's beta tracing has three trace-specific OTLP variables. `OTEL_EXPORTER_OTLP_TRACES_PROTOCOL` (`grpc`, `http/json` or `http/protobuf`) overrides `OTEL_EXPORTER_OTLP_PROTOCOL`. `OTEL_EXPORTER_OTLP_TRACES_ENDPOINT` overrides `OTEL_EXPORTER_OTLP_ENDPOINT`. The headers variable, `OTEL_EXPORTER_OTLP_TRACES_HEADERS`, is merged with `OTEL_EXPORTER_OTLP_HEADERS` instead of replacing it.

```bash
export OTEL_EXPORTER_OTLP_TRACES_PROTOCOL=http/protobuf
export OTEL_EXPORTER_OTLP_TRACES_ENDPOINT=http://localhost:4318/v1/traces
export OTEL_EXPORTER_OTLP_TRACES_HEADERS="Authorization=Bearer token"
```

Claude Code may remove developer-set per-signal endpoints and credentials at startup on machines with managed settings. Terminal sessions that get their collector from the Enterprise Admin Console's **OTLP endpoint** field don't follow your endpoint or protocol variables.